`skills/list`, the enumeration method in SEP-2640 (the Model Context Protocol Skills Extension, created 2026-04-23), gives a host everything it needs in one paginated pass. After paging through the listing, the host can build its skill registry, present a skill for approval, bind that approval to content, and verify every file it later reads. No second round-trip per skill is required. The saving matters most for hosts that connect to many servers, or to servers that have many skills.